**Q: I assumed the `Read` tool always hands back a string of file contents, but TypeScript won't let me access `file.content`. What am I missing?**

In the TypeScript Agent SDK, `Read` returns `FileReadOutput`, a union discriminated on the `type` field, and the format depends on the file type. Only the `"text"` variant has `file.content`, along with line counts. The others are `"image"` (base64 JPEG, PNG, GIF or WebP), `"notebook"` (cells), `"pdf"` (base64), and `"parts"` (a `count` and an `outputDir`). Narrow on `type` first:

```typescript
import type { FileReadOutput } from "@anthropic-ai/claude-agent-sdk/sdk-tools";

function summarize(out: FileReadOutput) {
  switch (out.type) {
    case "text": return out.file.content;
    case "image": return out.file.type;
    case "notebook": return out.file.cells.length;
    case "pdf": return out.file.originalSize;
    case "parts": return out.file.outputDir;
  }
}
```